`commercial-legal:review` and `litigation-legal:chronology` are two skills from other plugins that the legal-clinic plugin's `build-guide` skill (anthropics/claude-for-legal) gives as example cross-plugin checks, meaning outside skills that students run under supervision. `commercial-legal:review` (NDA triage, vendor review) is suggested for a transactional clinic: the student runs the review, and the output is flagged for supervisor review before going to the client. `litigation-legal:chronology` is suggested for an immigration clinic to build a timeline from client documents, flagged for supervisor review before it feeds a filing.